Knitting patterns are written row by row, in shorthand such as "K2, p2. Rep to end. Turn." When a knitter asks a pattern helper app how the cuff is shaped, the developer wants the answer to point at complete rows, never at a fragment between two periods.

The Claude API citations feature chunks plain text and PDF documents into sentences automatically. Custom content documents hand that decision to the developer. Each text block supplied becomes one chunk, which is the smallest unit Claude can cite, and the API performs no further splitting.

So the app sends one block per row:

```json
{
  "type": "document",
  "source": {
    "type": "content",
    "content": [
      {"type": "text", "text": "Row 1: K2, p2. Rep to end. Turn."},
      {"type": "text", "text": "Row 2: Knit all stitches. Turn."}
    ]
  },
  "citations": {"enabled": true}
}
```

Row 1 stays whole despite containing three periods.